When people check what Claude has produced, the usual method is to compare it against something outside of Claude's answer. This pattern of external verification came from asking 129 Claude Academy participants about discernment, one of the four Ds of AI Fluency. It is a finding of "Anthropic Education Report: How people check Claude's work".